A Claude Enterprise organization may need to bill Claude spend to a client-matter number, a cost center or some other code. It may want several claude.ai projects summed into a single figure, or want claude.ai to mirror codes kept in a separate system. Its projects may also be too numerous for manual labeling. The feature for each of these needs is project tags, which are in beta and can be set through the Admin API.